Making a Claude Agent SDK agent read-only comes down to leaving it without any write tool. Limiting two settings to the same three tools, `Read`, `Glob` and `Grep`, achieves that. One setting controls which built-in tools are present at all, and that is `tools`. The other controls which ones run with no prompt, and that is `allowed_tools`. The technique is described in "Build a Scheduled Repository Reviewer," a standalone recipe in anthropics/claude-cookbooks.